Luis writes client materials for a financial planning firm. An advisor hands him notes from a meeting with a recently widowed teacher and asks what the opening two pages of the pitch should say.

The investment-proposal skill in anthropics/financial-services (meeting-prep-agent plugin) defines both, at one page each. "About Our Firm" covers the firm overview, history and AUM (assets under management), the investment philosophy in plain English, team bios relevant to this client, and the client service model, meaning how often the firm meets the client and whom the client calls. "Understanding Your Needs" restates the prospect's goals and concerns, for the reason the skill gives: "show you listened". It also lists the key planning considerations identified in discovery and describes what success looks like for the prospect. Luis would build that second page from the advisor's meeting notes.